"Update shared chat" is a control in the share dialog of a Claude chat on claude.ai. People invited to a chat see a snapshot, the chat as it was when it was shared, so messages sent afterward don't appear for them. Clicking "Update shared chat" replaces the old snapshot with the current one. The change applies to everyone who has access to that shared chat.